For working with backtests of trading strategies from Claude, one marketplace plugin provides tools named `cancel_backtest`, `compare_backtests`, `custom_benchmark`, `diff_iterations`, `edit_backtest`, `explain_grade`, `explain_parse`, `export_pine`, `get_analysis`, `get_backtest`, `get_backtest_data` and `get_iterations`. The plugin parses a strategy described in plain English into exact rules, runs it on real market data and returns a graded report. These tools come from TextToQuant.